`guide` is the default pedagogy posture (the supervisor's setting for how much drafting Claude does) in the draft skill of the legal-clinic plugin, part of Anthropic's claude-for-legal repository. Under it, Claude is told to produce the document's structure and the checklist, then ask the student to draft each section. Claude gives feedback on the student's draft, covering register, reading level, required elements and what the student missed. It offers to fill in a section only once the student has made one attempt.